**Decision Guide: Which Windsor.ai for Local Business Tool Fits the Job?**

Windsor.ai for Local Business, a plugin for Claude, offers five slash commands and one agent. The choice depends on whether you want to respond, publish, measure or investigate.

**Google reviews are waiting for an answer.** Use `/review-replies`. It finds Google Business Profile reviews that lack an owner reply, drafts responses, and publishes them once you approve.

**Social comments are waiting for an answer.** Choose `/comment-inbox`. Its scope is comments on Instagram, TikTok, YouTube, Facebook Pages and LinkedIn Pages, plus Threads replies, where the account has not responded. It drafts replies, and posting or hiding follows your approval.

**You have something to announce.** Pick `/publish-post`, which drafts one post. The destination can be Instagram, Facebook Pages, LinkedIn Pages, Threads, TikTok, YouTube or Google Business Profile, or several of them as a cross-post. Every version needs your approval first.

**You want numbers by location.** Run `/local-report`. It covers the last 30 days of views on Search and Maps, calls, direction requests, website clicks, top search keywords, and new and unanswered reviews for each location.

**You want numbers by social platform.** Run `/social-report`, which summarizes 30 days of organic results across Instagram, Facebook Pages, LinkedIn Pages, Threads, TikTok and YouTube and names the best posts per platform.

**The question takes several steps.** Turn to the `local-business-analyst` agent, for example to diagnose why calls, direction requests or views fell. It works on one local business or on all locations of a brand or agency client.